**Decision guide: shortening history when Claude's thinking is preserved**

Long conversations on the Claude API eventually need trimming. On models that run the prefix check, such as Claude Fable 5.1, a replayed `thinking` block verifies only when everything before it is unchanged, so removing old turns while keeping recent ones is a break. First find your current method.

| Method | Pattern | Kind |
|---|---|---|
| Sliding window that drops the oldest turns whole | `rolling_truncation` | `blocks_removed` |
| First message and newest turns kept, a run between them removed | `tail_kept` | `blocks_removed` |
| Older turns swapped in place for a shorter summary, tail intact | `compaction_summary` | `blocks_replaced` |

**Can the server manage the history?** Server-side compaction or context editing can replace client-side trimming.

**Must retained turns keep their thinking while your client controls the trimming?** Only on-demand compaction under the `compact-2026-09-04` beta does that: thinking verifies behind its compaction block. A sliding window qualifies only once it summarizes, because merely dropping turns is not enough. Outside the beta, no client-side form keeps that thinking.

**Can you do without a verbatim tail?** Use simple compaction. The request holds the summary and the new turn, and nothing older is replayed.

**Do you need the tail but not its reasoning?** Keep your method and give up the retained turns' thinking. Either strip it in a deterministic, recorded way, or send `drop_block` as the `prefix_mismatch_behavior`, which drops failing blocks without rejecting the request. The two are equivalent in effect. After keep-tail compaction, apply `drop_block` from the compaction onward, and never give up the thinking partway through a tool round. Measure the result and write the decision down.